**Claude Managed Agents and the user profile ID header**

Claude Managed Agents sessions ignore the `anthropic-user-profile-id` header. On Claude API Messages requests, that header carries a user profile's `uprof_` ID so that Anthropic can attribute the request to one end customer. Since a session disregards it, the session's usage isn't attributed to any end customer. An organization that serves end customers through Claude Managed Agents should contact its Anthropic account team.